Mirela directs a small landscape-architecture studio. This month she owes one client a proposal and wants to answer a city's call for bids. Anthropic's Small Business plugin handles these with `proposal-builder` and `grant-rfp-writer`, and both share one requirement for their connected path: a file store, meaning Google Drive or Microsoft 365.

Their optional connectors differ. `proposal-builder` can draw on Apollo, Atlassian, Canva, DocuSign, Notion, Trello and Zoom, and on a ledger (an accounting connector such as Xero) or a payments connector for pricing history and the deposit invoice. `grant-rfp-writer` can add DocuSign, Calendar and Trello.

Should Mirela connect no file store, both still run. The proposal skill takes her uploads and returns a DOCX or PDF; the grant skill works from uploaded documents plus web search.